**Claude Opus 5.6 on Microsoft Foundry: will the SDK retry its refusals?**

*Hey folks, first week on Foundry. We'd love to use Opus 5.6 and have refused requests go to a second model automatically.*

It depends on who hosts your Foundry deployment. The feature you want is client-side fallback, SDK middleware that is in beta and works on the Messages API. Microsoft Foundry (hosted on Anthropic) supports it for the same twelve models as the Claude API, and Claude Opus 5.6 is among them. Microsoft Foundry (hosted on Azure) supports only five: Claude Opus 5.5, Opus 5, Sonnet 5.6, Sonnet 5.5 and Haiku 5.5. The Azure-hosted list has no Opus 5.6, no Claude Fable model and no Claude Mythos model.